`Can only use --worktree in a git repository` has three possible fixes in Claude Code, depending on the directory and what you want. If the folder has no version control, run `git init` in it, create a first commit, and retry `claude --worktree`. If it is a checkout of another version control system, configure the hook that the message suggests; a `WorktreeCreate` hook provides custom worktree creation in place of git. If you would rather work in the directory directly, without a worktree (a separate, isolated working directory), start Claude without `--worktree`.